**Q: I cloned the anthropics/courses repo and I'm on lesson 5 of the prompt evaluations course, the promptfoo intro. What do I actually have to do to kick off the eval?**

There are two steps, and the order matters. The README in `prompt_evaluations/05_prompt_foo_code_graded_animals`, the folder for lesson 5 ("Promptfoo for evals: an introduction") of Anthropic's prompt evaluations course, tells you to begin by setting your `ANTHROPIC_API_KEY` environment variable. Once that variable is set, start the evaluation with this command:

```
promptfoo eval
```

So the key goes into your environment first, under the exact name `ANTHROPIC_API_KEY`, and `promptfoo eval` comes second. The lesson's README lists no other setup step before the command, and it shows the command without any extra arguments.